**Can I show or hide the chat or participant list from my own code in Zoom's Video SDK UI Toolkit?**

Yes. The Zoom Video SDK UI Toolkit has visibility methods for this. Calling `uitoolkit.hideAllComponents()` hides every component and takes no argument. Four components have their own pair of show and hide methods, each taking a container: controls, chat, users (the participant list) and settings.

```javascript
// Hide all components
uitoolkit.hideAllComponents();

// Show/hide individual components
uitoolkit.showControlsComponent(container);
uitoolkit.hideControlsComponent(container);

uitoolkit.showChatComponent(container);
uitoolkit.hideChatComponent(container);

uitoolkit.showUsersComponent(container);
uitoolkit.hideUsersComponent(container);

uitoolkit.showSettingsComponent(container);
uitoolkit.hideSettingsComponent(container);
```